A legal team that wants a register of its AI systems under the EU AI Act needs two values for every system: one of six roles and one of six risk tiers. The roles are provider, deployer, importer, distributor, authorized representative and product manufacturer. The tiers run prohibited, high-risk, limited, minimal, GPAI (general-purpose AI) and GPAI+systemic. Asking "what systems do we have" or "classify this ai system", or mentioning an "eu ai act register", "ai system registry", "ai inventory" or "add an ai system", is meant to invoke the tool that keeps this record: `/ai-inventory`, from Anthropic's ai-governance-legal plugin in the claude-for-legal repository.